Only the wrapping changes between attaching a file at the creation of a Managed Agents session and attaching it later. At creation, the Java object that describes the uploaded file is passed unwrapped to `SessionCreateParams.builder().addResource(...)`. On an open session, it needs an outer layer, `ResourceAddParams.builder().betaManagedAgentsFileResourceParams(...)`. Both beta paths in the Anthropic Java SDK use one class for the description, imported from the package `com.anthropic.models.beta.sessions`: `BetaManagedAgentsFileResourceParams`.